**Cards in place of a calendar for routines**

Someone looking for a calendar of their routines in Claude Desktop's Code area after updating to v2.110.0 would have found cards instead. The calendar layout was taken out in that 2026-09-15 release, which left cards as the way routines were always displayed. The page affected by the removal was the Routines page.